# How to upload a new organization Plugin with the Claude Plugins API

Create Plugin, `POST /v1/organizations/plugins`, creates an organization-owned Plugin together with its first version. You send the version's files as `multipart/form-data`, optionally with a `marketplace_id` and `release_notes`.

**1. Confirm that your organization is eligible.** The Plugins API serves Claude Enterprise organizations only. Claude Platform (Claude Console) organizations cannot use it, and neither can organizations with HIPAA readiness enabled.

**2. Get the right credential.** The endpoint accepts an Admin API key with the `write:plugins` scope. Each organization gets 60 requests per minute, a limit shared by every Plugins API request that creates, changes, or deletes something.

**3. Pick a header.** You may send `anthropic-beta: ce-plugins-2026-09-01`, which is accepted but optional. If you leave it out, the request must carry `anthropic-version`.

**4. Gather the files.** The manifest, `.claude-plugin/plugin.json`, has to be among them. Send either one part per file, with the part's filename set to the file's path inside the Plugin, or one `.zip` or `.plugin` archive that holds everything.

**5. Name every file part `files[]`.** A part called plain `files` is not read.

This cURL request uploads a manifest and one skill. It omits authentication with the Admin API key, which you need to add.

```bash
curl https://api.anthropic.com/v1/organizations/plugins \
  -H 'anthropic-beta: ce-plugins-2026-09-01' \
  -F 'files[]=@plugin.json;filename=.claude-plugin/plugin.json' \
  -F 'files[]=@SKILL.md;filename=skills/review-pr/SKILL.md'
```

The `filename=` portion places each local file at its path within the Plugin, so the local `SKILL.md` becomes `skills/review-pr/SKILL.md`.